**Q: My matrix mixes mass and cost with criteria where bigger is better. How does the Claude for Manufacturing trade study skill keep those straight?**

The trade-study-report skill requires each criterion's direction to be explicit and verified before it computes any weighted totals. Direction means whether a lower or a higher value counts as better. Mass and cost are lower-is-better, while other criteria are higher-is-better. The check comes first because the error is hard to see afterward: getting one criterion backward silently inverts the result, and nothing about the arithmetic looks wrong when it happens. The skill points Claude to `reference/matrix-and-scoring.md` for this step.